`ZoomVideoSDKSteamingJoinContext` is the name of the streaming join context struct in the Zoom plugin's Windows Video SDK API reference, kept in anthropics/knowledge-work-plugins. The identifier is spelled with "Steaming", lacking the r of "Streaming". Two nearby structs begin with a lowercase `tag` prefix: `tagVideoPreferenceSetting` covers video preference settings and `tagProxySettings` covers proxy configuration. The reference shows each with a comment and no fields.

```cpp
struct ZoomVideoSDKSteamingJoinContext {
    // Streaming join context
};

struct tagVideoPreferenceSetting {
    // Video preference settings
};

struct tagProxySettings {
    // Proxy configuration
};
```